# Questions an organization admin asks about flagged-message access

These answers apply to the Safety Cases API on Claude Platform. The API is in beta, is part of the Compliance API, and lets your tools read the messages flagged in a Safety Case that Anthropic sends you.

**What credential reads a flagged message?**
An access token carrying the `flagged_messages:read` scope. Getting one takes the admin role in the Claude Console organization.

**Can I confine a token to one workspace?**
Obtaining it for one workspace doesn't confine it. The token covers every workspace in its organization.

**How does an unattended job get such a token?**
Through Workload Identity Federation. Create a federation rule in the Claude Console with the `flagged_messages:read` scope, and match the rule to one exact workload identity. Give the rule's service account the admin role as well.

**Does a read show who sent the message?**
It shows the sender that Anthropic recorded, in `actor`. There is never more than one per message, and the field is `null` when none was recorded. A personal key or a user's sign-in yields a `user_actor` with `user_id` and `email_address`. A workspace key yields an `api_actor` with `api_key_id`. A service account yields a `service_account_actor` with `service_account_id`.

**Why is `email_address` empty on all our `user_actor` records?**
In an organization without a parent organization it is always `null`. Other organizations can see `null` too.

**Is the `user_actor` the author of the prompt?**
Not necessarily. It identifies the account only. To find the person who wrote the prompt, consult your own logs.